While revising her team's runbook, a technical writer follows its steps against a fresh checkout of an error-triage sample. Step two says to run a Python file, and the file is nowhere in the folder. She suspects a broken clone.

The clone is fine. Her runbook describes the old claude-cookbooks version of the Sentry × Claude Managed Agents example, and three of its scripts were removed when the example moved to anthropics/claude-quickstarts:

```
setup_agent.py
update_agent.py
agent_config.py
```

She should delete every reference to them. In the claude-quickstarts version, the vault, environment and agent are defined in `agents/sentry-triage/*.yaml` and created with `./agents/setup.sh` and the `ant` CLI. The runbook's steps for changing the agent need rewriting too: edit the YAML, then re-run `./agents/setup.sh`. The scheduled triage runs the same way as before.